Priya runs infrastructure at a logistics firm. Developers there already reach Claude Code through a LiteLLM proxy, and now the finance team wants Claude inside Excel without anyone getting an individual Claude account. She wonders whether the proxy needs to speak a new protocol.

It doesn't. The Claude Office add-ins (Claude for M365, covering Excel, PowerPoint, Word and Outlook) can connect through an LLM gateway, a proxy that routes requests to the organization's chosen provider. They support the same three gateway API formats as Claude Code: `anthropic`, `bedrock` and `vertex`. Priya tells the add-in which one her proxy uses by setting `gateway_api_format` in the add-in manifest:

```
gateway_api_format: bedrock
```

The default is `anthropic`. The choice matters because each format has its own set of endpoints that the gateway must expose.